Unset optional fields come out as `null` from the serializer at a smart-home support service. The same code builds the team's findings on flagged Claude messages, where reviewers sometimes rule on individual messages and sometimes don't.

This affects `verdicts`, the optional per-message list in a response file for a Safety Case (Anthropic's request to investigate messages) in Enterprise Frontier Safeguards (beta). Omitting the list is valid, but `null` never is, so the serializer must drop the key when there are no per-message judgments. When there are some, give one entry per judged message:

```json
{"item_id": "msg_01XFDUDYJgAACzvnptvVoYEL", "determination": "violation", "policy_category": "cyber"}
```

The `policy_category` key is optional and accompanies `violation`. Reviewers may leave some messages unjudged. However, every `item_id` must belong to the Safety Case, and none may appear twice.